**Stopping the manual link-and-quote check**

Every Friday, policy analyst Dmitri clicks through each link in the research briefs his agent drafts, confirms the quotes, and pastes corrections back in. He wants the checking and the rework to happen before the brief reaches him.

Outcomes in Claude Managed Agents fits, because it lets an agent verify its own work through a grade-and-revise loop. The Claude Cookbook recipe "Outcomes: agents that verify their own work" (May 2026) builds nearly his case. A writer drafts a cited research brief. A stateless grader fetches every URL and checks every quote against a rubric, a written list of criteria. The grader's feedback drives revisions until the brief passes. The recipe covers `user.define_outcome`, the `span.outcome_evaluation_*` events, and how to write a rubric the grader can act on. Dmitri's first step is turning his Friday checklist into such a rubric.